An insurer buys a claims-summarizing tool that runs Claude on Amazon Bedrock, and it has chosen to keep the bucket and encryption key for retained conversations in its own hands. Its security team asks the vendor exactly what access the vendor needs. The vendor's first draft requests read and write on the whole bucket.

Enterprise Frontier Safeguards (EFS), which keeps retained prompts and responses in customer-controlled storage, needs less than that. When the end customer holds the S3 bucket and KMS key, they grant the AWS role of the platform (here, the vendor) this access:

* `s3:GetObject` and `s3:PutObject`, only on `amazon-bedrock-retention-storage-validation/*`
* `kms:GenerateDataKey` and `kms:Decrypt` on the key

The grant exists so that the platform can save the bucket on the customer's Bedrock project. The vendor should narrow its S3 request to that one prefix and add the two KMS permissions.